How often identical content recurs is a key thing to check before trying to reuse Claude's earlier work on a prompt. A long text that is included in request after request to the Claude API is a strong candidate, while a text that comes up rarely is a weak one. The greatest effect comes when the repetition is extremely frequent. This need for high frequency is one of the limitations of prompt caching.